**I trimmed history at the compaction block and my late tool result now returns 400**

With `compact_20260112` on the Claude Messages API, I've always deleted everything before a `compaction` block. With async tools that broke. What changed?

**Answer:** Dropping those messages is normally fine under threshold compaction, but async calls add an exception. Check each call's latest result before the block. If it has `status: "running"`, the call was still running at the block, and you need to retain the earlier messages, including after the call ends. With them present, the call takes its later results as usual, whether or not the block holds a summary. Once they're removed, any request carrying a later result for that call fails with a 400 error, which matches what you're seeing.